**Why some developers never see a prompt for company settings**

Priya, an organization Owner at a logistics firm, pushes a hook to all her engineers and braces for complaints about pop-ups. Most engineers report seeing nothing.

That is expected with Claude Code server-managed settings, the configuration that Teams and Enterprise organizations deliver from Anthropic's servers. In an interactive session able to show the security approval dialog, Claude Code v2.1.315 or later skips it and applies the settings only when every condition holds:

- The settings come from `api.anthropic.com`, fetched with a Team or Enterprise claude.ai login saved by `/login` or `claude auth login`.
- `forceLoginOrgUUID` in the machine's MDM policy or managed settings file is unset or includes the login's organization.
- On v2.1.337 or later, if the machine leaves `forceLoginOrgUUID` unset, its `allowedAdminConsoleOrgUUIDs` setting is unset or includes that organization.

Engineers whose sessions miss any condition are still asked.